The `"permission_mode"` category of Claude Code's OpenTelemetry event `claude_code.safety_event` covered two situations. One was `dontAsk` mode or plan mode. The other was a prompt with no category, meaning that no `category` value names its check, in a session that can't show prompts, as with `--permission-prompts none`. The detail attributes are `reason_code`, such as `"mode:dontAsk"`, and `reason_type`, such as `"mode"`. Only Claude Code v2.1.307 through v2.1.311 send safety events; v2.1.312 and later don't.